**Adding semantic search to a Claude app: where the key comes from**

A developer building search alongside Claude will find that Anthropic does not offer an embedding model, meaning a model that converts text into vectors whose closeness reflects meaning. Voyage AI, a third-party provider that Claude Platform's embeddings guide covers, fills that role, and access to it begins in MongoDB Atlas:

1. Log in to Atlas, or register an account.
2. Inside your project, choose **AI Model APIs** from the navigation bar.
3. Click **Create model API key**, enter a name, and confirm with **Create**.

The resulting credential is called a model API key.